**Q: What do the first few chapters of Anthropic's Prompt Engineering Interactive Tutorial cover?**

The opening level is labeled Beginner and has three chapters. Chapter 1 is Basic Prompt Structure, Chapter 2 is Being Clear and Direct, and Chapter 3 is Assigning Roles. Each consists of a lesson and a set of exercises, like every chapter in the nine-chapter course. The README intends the course to be taken in chapter order, so these three come before the Intermediate level, which opens with Chapter 4. The tutorial, found in the GitHub repository anthropics/prompt-eng-interactive-tutorial, is no longer maintained, having been written for models that have been retired.